What makes a Claude Code plugin agent get dispatched reliably is describing, in prose, the situations it should respond to. Those descriptions live in the frontmatter `description:` field and in the "When to invoke" section of the agent body. That claim is the conclusion of the agent triggering guide in the plugin-dev plugin, the file `triggering-examples.md` in its agent-development skill.